**DeleteSkill and DeleteVersion**

DeleteSkill and DeleteVersion are the two deletion operations of the Claude Skills API, one for each of its levels. DeleteSkill deletes the skill named by `skill_id`. DeleteVersion deletes a single version of a skill and therefore takes both `skill_id` and `version` in its path.

```http
DELETE /v1/skills/{skill_id}
DELETE /v1/skills/{skill_id}/versions/{version}
```

The first request is DeleteSkill and the second is DeleteVersion. The Skills API has left beta, so these calls are sent without a beta header.